**I rewrite the tool input in a `PreToolUse` hook and return `permissionDecision: 'defer'`, assuming the rewrite carries through to whatever decides next. It gets lost. Is this a Claude Agent SDK bug?**

No, that combination behaves this way: `'defer'` drops the modified input, so it shouldn't be returned together with `updatedInput`, the field that holds your rewritten tool input.

If you want to change the input without making the decision yourself, leave `permissionDecision` out. The Claude Agent SDK then still applies your modified input through the normal permission evaluation. The values `'allow'` (auto-approve the modified input) and `'ask'` (show it to the user for approval) also work alongside `updatedInput`.